**Q: Did Assembled only put Claude in its product, or did the staff use it for their own work too?**

Staff used it as well. John Wang, co-founder of the support operations platform Assembled, said in Anthropic's case study that the company used Claude extensively to help train its sales team on the product. Early on, salespeople used the Claude Slack bot to answer product questions during sales calls. Wang said this was so effective that Assembled began offering all employees a monthly budget for large language models (LLMs). Employees can choose any AI model with that budget, but according to Wang, "many prefer Claude for its natural, empathetic interactions."